Comparing what a key holds with what a Compliance API request accepts takes one look at the error body. One list names the key's current scopes, such as `read:compliance_activities`. A second list names acceptable scopes, such as `read:compliance_user_data` and `read:org_audit`, of which one is needed. In the message, the first list follows `Got:` and the second follows `Needed one of:`. The error that carries this text has the type `permission_error`.